Adding a plugin to Claude may not be all you need to use the outside service it works with. Whoever provides that service operates it, and they may ask for a separate account with them or a paid plan of theirs. This applies to any service reached through one of the plugin's bundled connectors, which are listed under **Connectors** on the plugin's page.